**A project created from the Daily folder**

In Claude Cowork, a project can be created from a working folder. In the "Daily bookends" workflow the folder is Daily, where morning briefings and evening wraps are saved as dated Markdown files. Creating a project from it keeps three things attached to that work: the user's priorities, their mute list and their tone.